Sales reps use a call assistant that writes objection-handling notes while the customer is still on the line. The notes arrive too late, and the company would rather spend more than wait.

Fast mode on Claude Platform buys speed with money. On Claude Fable 5.2 or Claude Opus 5.5, set this on the request:

```
speed: "fast"
```

It gives up to 2.5x higher output tokens per second at twice the standard token prices. The 2.5x figure is an upper bound on output speed.

One warning affects the design: switching speed mid-conversation misses the prompt cache. A toggle that flips to fast mode only when a call gets tense would lose the cache hit on the conversation so far. Choosing the speed when each call's conversation begins, and keeping it until the end, avoids that miss.